**`model_id_overrides` entries: Claude API ID on the left, your name on the right**

`model_id_overrides` matters on Microsoft Foundry because a self-hosted Claude Managed Agents server sends the model ID as the deployment name. A deployment with a different name needs an entry:

```yaml
inference:
  provider: foundry
  foundry:
    resource: my-resource
  model_id_overrides:
    claude-opus-5-6: team-a-opus
```

Amazon Bedrock has the same setting (`claude-opus-5-6: us.anthropic.claude-opus-5-6`), as does Google Cloud (`claude-haiku-4-5: claude-haiku-4-5@20251001`). Both sides of an entry must refer to the same model.